Before an owner-approved publication goes out through a Telegram bot, two things can be reviewed: the drafts and the destinations. In the MakeBox Telegram Bot MCP plugin for Claude, made by MakeBox AI, a dedicated component performs that review as part of assisting with authorized Telegram bot content. The plugin's listing names this component telegram-publishing-specialist.